The reminder bot at a crossword-hint app skips weekends and restarts its countdown whenever a file changes. Applied to Anthropic's investigation requests, both habits produce a due date that is too late.

For a Safety Case in Enterprise Frontier Safeguards (beta) on Claude Platform, the window is 7 calendar days from `created_at`, the UTC time at which Anthropic sent it. `updated_at` only says when Anthropic last updated the file. In Python:

```python
from datetime import datetime, timedelta

created = datetime.fromisoformat("2026-11-23T18:42:07+00:00")
deadline = created + timedelta(days=7)  # 2026-11-30 18:42:07 UTC
```

Once the case closes, `status.reason.type` shows the outcome. `responded` means Anthropic has your response, `window_ended` means no valid response arrived within those 7 days, and `ended_by_anthropic` means Anthropic ended the case before they ran out. `status.reason` is `null` if Anthropic gave no reason.